One token, one workspace: an OAuth access token obtained through workload identity federation in the Claude API never spans several workspaces, even when the rule behind it is enabled for many. In that case, the caller picks the workspace while exchanging for the token, from those where the rule is enabled. This scoping is how a federation rule, the beta `BetaFederationRule` object, mints its tokens.